Two claude.ai chats use the same uploaded data file, and code execution is on. Removing the upload through the Compliance API (Claude Enterprise only) leaves the copy kept for running code in place. Getting rid of that working copy means deleting each chat that uses the file, so both chats in this example have to go, permanently. The endpoint with this limit is Delete file, which handles chat files and project files and requires the `delete:compliance_user_data` scope.